Sessions that were already running should be stopped whenever you tighten an agent's network limits, because editing the files does not touch live sandboxes. Each existing sandbox holds on to the rules it has, and the check made at its session's next work item compares it with the signed ceiling rather than the revised starting policy. Only sandboxes created afterwards pick up the edit. This applies to both ceilings and starting policies (`policy.yaml`) in the openshell-policy quickstart for NVIDIA OpenShell in anthropics/claude-quickstarts.